If your Claude Code status line script prints `vim.mode` from the JSON session data, the vim mode can show up in two places: once in your custom bar, and once as the built-in `-- INSERT --` text under the prompt. To drop the built-in text and keep only your script's version, turn on the optional `hideVimModeIndicator` field inside `statusLine` by giving it the value `true`:

```json
{"statusLine": {"type": "command", "command": "~/.claude/statusline.sh", "hideVimModeIndicator": true}}
```